An assistant professor preparing a funding proposal is unsure how to argue that her work matters without relying on general claims. For grants, the Optimization Function Selection skill in Anthropic's bio-research plugin points to the Broader Impact section and asks for three things there. First, explicitly name the evaluation framework, the standard by which the project should be judged, such as basic science or technology. Second, provide the two-axis assessment; for basic science, the axes are how much was learned and how general or fundamental the object of study is. Third, score the project on each axis with evidence. This is more direct than the skill's advice for paper abstracts, where the framework is signaled implicitly through word choice. The underlying principle is "Lead with Your Metric: Don't assume others share your framework."